**Choosing a key for repositories in Claude Tag Bundle events**

A report that joins Activity Feed events to a repository inventory should use the GitHub ID as its key, since a repository name in an event may be stale. For removed repositories, the name may be missing altogether. That happens when an organization storing data outside the US makes the change with the Claude Tag API (beta, Claude Enterprise organizations only). It also happens when the organization uses a customer-managed encryption key, might use one, or couldn't be checked. The IDs are in the items of `github_access_changes`.